**Q: I'm new to MCP. My server asks the client which folders it should work in. Which schema types behind that are being phased out?**

That feature is called Roots. In the Model Context Protocol (MCP) it gives a server informational guidance about the directories or files to operate on. SEP-2577, a proposal created on 2026-04-14, deprecates five Roots types:

- `Root` represents a root directory or file.
- `ListRootsRequest` is the server-to-client request for `roots/list`.
- `ListRootsResult` is the result containing the roots array.
- `ListRootsResultResponse` is the JSON-RPC response wrapper.
- `RootsListChangedNotification` is the notification a client sends when roots change.

They are annotated as deprecated rather than removed, so your server keeps working during the deprecation period. SEP-2577 names tool parameters, resource URIs, server configuration and environment variables as more explicit ways to provide working directory context.